A regional bus operator runs a rider-help chatbot on the Messages API, and procurement has handed its developer three monitoring vendors to compare. She needs one test that decides which of them can show the chatbot's Claude requests step by step.

That test is OTLP, the OpenTelemetry Protocol. Claude Platform's OpenTelemetry tracing records each request as a trace, made of spans such as a model request or a tool use, and any platform that accepts OTLP can receive those traces. Anthropic names partners such as Datadog and Honeycomb, but they are examples and the list is not closed.

For a vendor that passes, she can install the Anthropic SDK and register a tracer provider, which needs no permission. Alternatively, an Admin can add a destination in the Claude Console or with the Admin API.